**Can Claude answer questions about charts inside a PDF?**

*So, our quarterly reports are mostly graphs with a few paragraphs in between. Do I need to crop out the figures and send them separately, or can I just hand over the PDF?*

Hand over the PDF. With PDF support in the Claude API, a model such as Claude Opus 5.6 (`claude-opus-5-6`) receives an image of every page along with the extracted text. That lets you ask about charts, diagrams and other non-textual content directly, and the response can draw on the visual material and the written material alike. All active Claude models support PDF processing. Since the feature depends on vision, the limitations that apply to other vision tasks apply to PDFs too.